**Q: We have years of old .doc and .xls files in SharePoint, plus OneNote notebooks. I assume Claude handles OneNote but chokes on the legacy stuff?**

It's the reverse. From SharePoint and OneDrive, Claude's Microsoft 365 connector reads:

- Word, Excel, and PowerPoint files, including the older `.doc`, `.xls`, and `.ppt` formats
- PDF
- Plain-text formats such as `.txt`, `.md`, and `.csv`

Other formats can't be read, and OneNote is one of them. Your old Word documents and Excel workbooks are therefore readable formats, while the notebooks are not. Access also follows each member's existing Microsoft 365 permissions, so Claude reaches only the files that the member could already see. The Help Center article "Connect to Microsoft 365" has the full list of file types.